An SDK message that an index is out of bounds, seen while using client-side fallback on Claude Platform (the beta middleware that resends refusals to listed models), points to something shared across clients. A middleware with a longer fallback list has used the same record of which model answered. That record is the state object, and the fix is to create one for each client instead of reusing it between them.